The Restream plugin for Claude, which creates and manages live streams, includes seven tools that deal with events and their destinations:

```
create_event
edit_event
get_event
list_user_events
edit_event_destination
list_event_destinations
enable_event_external_scheduled_broadcasts
```

Going by their names, four of them create, edit, fetch and list events. Two edit and list an event's destinations, and the last one enables external scheduled broadcasts for an event.